Accountants who want faster audit prep and a quicker month-end close in Claude Cowork can add a ready-made set of eight close-week skills, one of which is `/journal-entry`. The package arrives already able to match records across ledgers and lay out a journal entry, and its scope extends to reconciliation, financial statements and variance analysis. In Cowork it is called the Finance plugin.